An on-call engineer at a telehealth scheduling company sees the same Zoom sign-in error number three times in one night, each time with different text, and once with no text at all. He can't tell whether he has one problem or several.

The OAuth error reference in the Zoom plugin, a partner-built Claude plugin for Zoom integrations, lists three forms of error 4700, so the message decides the next step:

- **Empty message:** the cause can vary depending on the API. Use the tracking ID to find additional information in the logs, and contact Zoom for further assistance.
- **"Token cannot be empty.":** the token is missing. Verify that it is present in the header and that its value is correct.
- **An exception message:** this is a catch-all for unexpected errors. Report the error code to Zoom.